**Q: We share a Slack channel with a partner company. Mentioning @Claude there produces nothing, not even an error. Which setting controls this?**

A channel shared with another company is a Slack Connect channel, and Claude Tag is off in those by default. A mention gets no reply and no notice, which matches the silence you're seeing. The setting is **How should Claude work in channels with guests**. An Owner or a Claude Tag admin can change it to turn Claude on for one channel, a workspace, or all of Slack, so ask whoever runs your Claude plan. In Slack Connect channels, Claude reads posts from apps, bots, and workflows as context but doesn't reply to them.